The Compliance API on Claude Platform does not record activity retroactively. Its Activity Feed begins at the moment the API is first enabled for an organization, and nothing earlier is backfilled. One category differs: if the organization is enrolled in Access Transparency, Access Transparency events are recorded even while the Compliance API is off. The feed can therefore hold some of those events dated before enablement.